**A connector listed as hidden**

Months ago Lamar Usman added his team's wiki to Claude Code himself with `claude mcp add`. Last week an Owner added the same wiki, at the same URL, as a claude.ai connector (an MCP server configured in claude.ai). Lamar now sees that connector marked hidden in `/mcp` and wonders whether it is broken.

Nothing is wrong. When a server added in Claude Code and a claude.ai connector point at one URL, the server added in Claude Code takes precedence. Lamar's own entry is the one in use, and the connector is listed as hidden for that reason.

He can leave things as they are. If he would rather use the connector, `/mcp` shows him how to remove the duplicate entry that is shadowing it.